**When a Claude Code hook returns no verdict because approval is required**

Some MCP tools need a person to approve them, and a hook's call cannot ask anyone for that. If a hook in Claude Code ends without a verdict for this reason, the error names both the tool and the MCP server that provides it:

```text
MCP tool "<tool>" on server "<server>" needs a person's approval, which a hook's call can't ask for
```

The remedy is written in the error itself, so apply the fix that Claude Code displays there.